While drawing an architecture overview for new hires, a technical writer named Odile hits a question. When her colleagues use Claude to operate their Kubernetes clusters through Ankra, is Claude the only AI model involved, or does another service take part?

The marketplace listing for the Ankra plugin answers that another service can be involved. According to the listing, some of the plugin's tools pass work to Ankra AI. Ankra AI is a model service run by the company Ankra AB through OpenRouter and Groq.

The statement applies to some tools, not to all of them. The listing does not name the tools itself and says that the plugin's README identifies which ones hand work over. Odile therefore reads the README, notes those tools, and marks Ankra AI as a separate step for them in her overview.